**Can my shared gateway reuse one user's cached MCP response for another?**

*We run a gateway in front of MCP servers for lots of users, and I'd love to cut duplicate `tools/list` calls. When is sharing allowed?*

That depends on the result's `cacheScope` field, defined in SEP-2549, the Model Context Protocol (MCP) proposal created 2026-04-09 that reached Final status. With `cacheScope: "public"`, any client or intermediary, including a shared gateway or proxy, MAY cache the response and serve it to any user. With `cacheScope: "private"`, only the client of the user who made the request MAY cache it, and shared caches such as multi-tenant gateways MUST NOT hand a cached copy to a different user. The current MCP specification has the authoritative requirements.